A chess-commentary bot on Claude got its best prompt while running at a generous effort level. To trim spending, the developer then dropped effort one notch and assumed the prompt would perform as before.

That assumption has no measurement behind it. The winning prompt was selected at the earlier effort point, and the direct interaction between prompt and effort is unmeasured. A prompt tuned under rich thinking may not hold at lower effort.

The insurance in an eval-driven cost-reduction search is the joint confirm, which tests model, prompt and effort as one configuration. The developer registers the quality, cost and mechanism gates first, re-samples effort around the chosen point at n>=3, and uses held-out games if he has any. He adopts the lower setting only if the combined configuration passes all three gates.